**The "Fingerprints on Your Own Work" exercise**

"Fingerprints on Your Own Work" is an exercise in Claude Academy's course on AI capabilities and limitations. It helps users spot training fingerprints, such as sycophancy and verbosity, in their own tasks. The user picks a task that they have actually run through AI before and for which they have a clear sense of good output. Run 1 is the straight version: prompt as usual and save the result. The later runs introduce slight variations, and the user watches what changes.